`vault_credential.refresh_failed` is the webhook event that the Sentry autofix quickstart (anthropics/claude-quickstarts) suggests registering for once the base fix loop works. The quickstart keeps its Sentry MCP OAuth credential in a Managed Agents vault, which is attached to each session. With a webhook registered for this event, a failed refresh of that credential reaches a person before the next issue's session fails on it. The quickstart's CLAUDE.md lists the extension as "Hear about a lapsed grant".